**Q: I want Claude to help me put a Zoom bot on a Linux server. Is there written guidance for that anywhere, or is it all desktop-app material?**

Yes, there is a guide for exactly this case. The Zoom plugin for Claude is a partner-built plugin in the anthropics/knowledge-work-plugins GitHub repository, and it helps with planning, building and debugging Zoom integrations. It includes a guide titled "Zoom Meeting SDK (Linux)", stored at `partner-built/zoom-plugin/skills/meeting-sdk/linux/linux.md`. The guide covers embedding Zoom meeting capabilities into Linux applications, with two uses in view: headless meeting bots, which join meetings without a user interface, and server-side integrations. It walks through prerequisites, a quick start, the core workflow and C++ code examples.